Jun, a site reliability engineer, collects traces from his Claude Code sessions. When he tries letting Claude run several diagnostics from one script, the session starts without that ability and gives the reason `OpenTelemetry tracing is on`.

The ability is Code Mode, an experimental feature in which Claude writes JavaScript that makes several tool calls in one step. What Jun does next depends on whether he needs his traces.

To keep traces on, he updates Claude Code to a version that meets Code Mode's telemetry settings requirement. To stay on his current version, and only if he can work without traces, he unsets three variables:

```bash
unset CLAUDE_CODE_ENHANCED_TELEMETRY_BETA
unset ENABLE_ENHANCED_TELEMETRY_BETA
unset ENABLE_BETA_TRACING_DETAILED
```

After either change, he starts a new session.